**Q: How much cheaper is Claude Opus 5.5 than Opus 5, and who notices the difference most?**

Anthropic estimated that Claude Opus 5.5 costs about 40% less to run than Claude Opus 5 for typical workloads billed by token. The saving is not spread evenly. For customers who pay by the token, Anthropic said the greatest cost difference shows up in longer-running, higher-context sessions, meaning sessions where the model works for a long time and reads a lot of material with each request. Anthropic noted that this type of Claude Code session had become more prevalent over the preceding six months. The 40% figure is Anthropic's estimate for typical workloads.